Claude Academy lists "AI Fluency: Framework and foundations" with a length of 4 hours and 1 quiz. The course teaches effective, efficient, ethical, and safe collaboration with AI. Once learners have finished the course, they have the opportunity to take a final assessment and earn a completion badge.